A QA tester for a webinar tool writes up three findings: nobody's video appears when they switch on a camera, latecomers see empty tiles for people already in the room, and a bad token leaves a frozen screen.

The key points of the Zoom plugin's session join pattern, in anthropics/knowledge-work-plugins, address each one for Zoom Video SDK web apps. These apps are event-driven, so listeners such as `peer-video-state-change` must be set up to handle participant video. On a mid-session join, the app must manually render the videos of existing participants:

```javascript
const users = client.getAllUser();
const currentUserId = client.getCurrentUserInfo().userId;

for (const user of users) {
  if (user.bVideoOn && user.userId !== currentUserId) {
    const element = await stream.attachVideo(user.userId, VideoQuality.Video_360P);
    document.getElementById(`video-${user.userId}`)?.appendChild(element);
  }
}
```

Join errors should also be handled gracefully; the example catches them and logs causes such as an invalid signature or password.